**`server.elicitInput` on a 2026-07-28 MCP connection**

Calling `server.elicitInput` from a server is the legacy Model Context Protocol pattern for elicitation, and the MCP Inspector's test servers exercise it through the `collect_elicitation` preset. On a 2026-07-28 (modern-era) connection the call errors, because server-to-client requests aren't allowed there. Its modern replacement is multi-round tool results (MRTR): the tool returns `input_required` with the elicitation embedded, and the client answers and retries `tools/call`.